**Q: Why does the claude-for-legal worker-classification skill treat someone who's already working so differently? What's at stake?**

According to that skill, part of the employment-legal plugin in Anthropic's claude-for-legal repository, classifying an existing arrangement is a liability assessment rather than a planning exercise. It lists these remediation implications:

- back pay, including overtime and meal/rest premiums
- unpaid employer-side payroll tax
- benefits eligibility that was denied
- unemployment and workers' comp back-exposure
- state penalties (in California, PAGA)
- IRS § 530 relief analysis
- in strict-test jurisdictions with ongoing work, the prospective exposure of letting the arrangement run another day

The skill is built to analyze a proposed engagement before work starts, so it stops when the engagement already exists.